Guest Wi-Fi and other networks with a sign-in page can answer Claude Code's requests themselves until you log in with a browser, after which you retry. An LLM gateway route can go wrong in a similar way; a direct test request helps find the hop to fix. Signs of such an intermediary include a server named `cloudflare` or `nginx`, an HTML page as the body, or no Anthropic request id. All three show up in the `Response:` clause of the error `API returned an empty or malformed response`.